# Glossary: status, type and code in a Claude API error

Three values describe a Claude API error, and Anthropic's SDKs treat them differently.

**HTTP status.** The number on the response, such as 429, 503 or 529. SDK status classes and status checks select on it. An error event sent inside a stream has no useful status: the value is the stream's 200, or it is missing. Such an event therefore matches neither a status class nor the class of an error code.

**Error type.** The `error.type` string in the JSON body, such as `overloaded_error`. SDK classification ignores it. A 503 labeled `overloaded_error` is handled as a 5xx, and the 529 class (`OverloadedException` in Java and PHP, `OverloadedError` in Ruby) does not catch it. Code that needs the type reads it from the error:

| SDK | Accessor |
| --- | --- |
| Python, TypeScript, Ruby | `type` |
| C# | `Type` |
| Go | `Type()` |
| Java | `type()` |
| PHP | `getType()` |
| Rust | `error_type()` |

**Error code.** The value in `error.details.error_code`, present on some errors only, which names one cause among several that share a type. The Messages API adds `enforced_spend_limit_reached` to the spend-cap 429. Go tests for it with `apierr.ErrorCode() == anthropic.ErrorCodeEnforcedSpendLimitReached`, where `apierr` is a `*anthropic.Error` and each code has its own constant. Rust uses the arm `CallError::Api(error) if error.error_code() == Some(&ErrorCode::EnforcedSpendLimitReached)`, taking `ErrorCode` from `anthropic::error`.

**Return types.** What the accessors give back depends on the language. Java wraps both `errorCode()` and `type()` in an `Optional`, which has to be unwrapped before a comparison. Ruby exposes `error_code` and `type` as symbols, so a Ruby handler compares them with symbols and not with strings.